Oskar administers Claude for a furniture manufacturer on an Enterprise plan. While tidying up company-wide options, he remembers that he wanted to adjust something on his own account as well. He opens the Organization and People headings in turn, hunting for his personal preferences among the company's pages.

His own settings are reached another way. From the new Organization settings layout on Claude Team and Enterprise plans, a person changes their own settings by opening the profile menu and selecting "Settings." That step takes Oskar out of Organization settings, so there is no need to keep expanding sections in the menu. He opens his profile menu, selects "Settings," and makes his change there.